If a group was added with `--no-mention` in the Telegram plugin for Claude Code and ordinary messages still do not arrive, local config cannot fix it, because Telegram filters them on its servers before they reach the bot. Only @mentions and replies get through by default, the same set the plugin handles under `requireMention: true`. The fix is a chat with @BotFather: send `/setprivacy`, select the bot, and choose Disable. That turns off Telegram's privacy mode for the bot.